**Decision guide: handling time-configuration problems while onboarding Claude for Manufacturing**

This guide covers what the `onboarding` skill of the Claude for Manufacturing plugin directs Claude to do when a plant's time settings are disputed or incomplete. Onboarding records a declared timezone for each data source and tests it with an offset self-check, which compares the timestamps of one event recorded in two systems. The difference found is called the skew.

**The check shows a skew and the user says the configuration is right.** Claude is to report the skew rather than override it. The measurement taken from the data is evidence, and the user's declaration is a claim that the measurement has just tested.

**The offset has not been tested.** Defer it. Under the skill's rule that setup never blocks, the item is added to the gaps list, and the skills it affects are named there.

**Nobody can yet define planned production time.** This figure is scheduled shift hours minus items such as breaks or planned maintenance windows. A missing definition is also deferrable and is listed as a gap with its affected skills.

**A second site's shift pattern is unknown.** It is handled the same way: onto the gaps list, affected skills named, setup carries on.

**A system has bare timestamps and no declared zone.** Timestamps without an offset or zone suffix are called naive. Setup still completes in this case, but the consequence lands later. The plugin's shared `absent-is-not-zero.md` rule tells any skill asked to correlate that system's data to refuse and to report the alignment gap, because the alternative is a correlation nobody can trust. A naive system whose zone has been declared is workable.